# Code review: a rebranding pull request for Claude directory listings

A team has both a plugin and a connector published in the Claude directory. This pull request renames the product from Acme Tickets to Acme Desk. It rewrites the plugin's README, changes the link behind a **Connect to Claude** button in the team's own documentation, and leaves this line of `plugin.json` as it was in the last release:

```json
"version": "1.4.0"
```

```diff
- https://claude.ai/directory/connectors/acme-tickets
+ https://claude.ai/directory/connectors/acme-desk
```

**Comment 1, blocking: raise `version`.** This plugin sets `version` in `plugin.json`, so the value should go up with each release. Installed copies look at it to tell that an update exists. Please change `1.4.0` to a higher number.

**Comment 2, blocking: revert the URL.** The final segment of that address is the connector's directory slug, and the slug was fixed at publication. It determines the permanent listing URL, in the form `https://claude.ai/directory/connectors/SLUG`. Change the display name through the dashboard and keep `acme-tickets` in the link. That permanent URL is the one to share from documentation or the button, since it takes users directly to the listing.

**Comment 3: the rename also needs `plugin.json`.** The plugin listing takes its name and short description from `plugin.json` and the README of the live version. Put the new wording in those files; it reaches the listing through a newly published version.

**Comment 4, for awareness.** If an Anthropic reviewer edited the plugin's name or short description during review, the listing retains the reviewer's wording.